Claude Docs limits what Claude can do in a doc, a rich-text document saved to a Claude account, in two ways. First, Claude works on a doc only when a signed-in person asks it to. Second, Claude always acts with the permissions of the person who asked, so it can't do anything that person isn't allowed to do. It can't, for instance, edit a doc for someone who only has view access.